**Getting the Claude Code plugin into a JetBrains IDE**

Adding Claude Code's plugin to WebStorm, IntelliJ IDEA or another supported JetBrains IDE involves an install followed by a restart of the IDE. Anthropic submits the plugin for publication, but the storefront that distributes it is third-party software that Anthropic neither endorses, maintains nor audits. That storefront is the JetBrains Marketplace. Because the plugin carries no CLI of its own, the `claude` command must be installed too.